**Q:** A vendor's Agent Skill calls an API with `curl` and has the token pasted into the script. I'd call that sloppy but low risk. Fair?

**A:** No, that script hits two High indicators in the enterprise risk tier assessment for Agent Skills. The `curl` call is a network access pattern, a category that also includes URLs, API endpoints, `fetch`, and `requests` calls. It is High because it is a potential data exfiltration vector, a route for data to leave your environment. The pasted token is a hardcoded credential, as is any API key, token, or password in Skill files or scripts. That one is High because the secret ends up exposed in Git history and in the context window.